Cache diagnostics depends on short-lived data. When a Claude Messages API request names an earlier response in `previous_message_id`, the API looks up that response's fingerprint, a stored set of hashes and token-count estimates. Retention of fingerprints is limited, and each one expires after a short period. Comparisons should therefore be run between closely spaced requests. If too much time has gone by, the usual result is `previous_message_not_found`.